# Troubleshooting: in-app Google sign-in in Claude Desktop on 3P

These entries cover Claude Desktop on 3P (third-party inference) when the provider is Claude Models on Google Cloud (Anthropic managed) and users authenticate with in-app Google sign-in, available in Claude Desktop 19.28495.1 or later.

**A user can't finish signing in.** Ask whether Google showed a checkbox reading **See, create, edit, and delete your Anthropic-managed Claude Platform resources**. When it appears, the user must select it.

**The organization restricts which apps can access Google data.** The Google administrator has to allow the OAuth client in the Google Admin console, under **Security > Access and data control > API controls**. The option to choose is **Specific Google data**, with the scopes that Claude Desktop requests by default:

```
openid
email
profile
https://www.googleapis.com/auth/claude.api
```

**A sign-in lasts only a week.** Look at **Audience** on the project's OAuth consent screen. With the **External** user type, each user is added under **Test users**, and a test user's sign-in expires after seven days. **External** is meant for a project outside the users' Google organization. If the project does belong to the same organization as the users, the right type is **Internal**.

**The administrator can't look up the Claude workspace ID.** The ID is listed under **Settings > Workspaces** in the Claude Console, opened from Google Cloud. Opening the Console takes a role such as `roles/claude.admin`, so a person without such a role needs to ask someone who has it for the ID.